A game studio's tools programmer saves only the readable sentence from each Claude reply into his conversation list. That habit dates from text-only chats. Now that his Python requests describe functions Claude can call, the saved history has no record that a function was ever requested.

With tool use in Claude's Messages API, the entire content structure must be preserved, including all blocks. A reply that uses a tool typically holds a text block and a tool use block, which carries the instructions about which function to call and with what parameters. Extracting only the text discards those instructions. He should append the complete response content instead:

```python
messages.append({
    "role": "assistant",
    "content": response.content
})
```

This keeps both blocks in `messages`. Because Claude doesn't store conversation history, that list is what carries the full context into future API calls.